**Briefing: What the `coinbase-mcp` Skill Does**

*Where it is found.* The `coinbase-mcp` skill is part of the Coinbase plugin, which appears in the Claude marketplace on claude.com.

*Its three tasks.* The plugin's listing gives the skill three tasks, in this order:

1. **Connect.** The skill links to the hosted Coinbase MCP, where MCP stands for Model Context Protocol. The method is native OAuth, an authorization standard.
2. **Verify.** It checks that access is in place.
3. **Use the tools.** It works with the tools that the selected client exposes. The listing names market data, portfolios and orders as areas for these tools, and adds "other supported workflows."

*The scope of access.* The marketplace listing describes the plugin's Coinbase MCP access as read-only. What that access reaches is market data, authorized balances and holdings, and order history. The mention of orders in the skill's description thus sits within a plugin whose stated access is read-only and whose summary refers to order history.

*Its relation to the `coinbase` skill.* A request does not always begin with `coinbase-mcp`. The plugin's other skill, `coinbase`, is the stated entry point when a person is setting up Coinbase, selecting a product, or making a request that more than one product could serve. That skill identifies the suitable Coinbase product and loads the workflows for it, while product-specific skills take care of connections.